`CLAUDE_CODE_ENABLE_GATEWAY_MODEL_DISCOVERY` is the Claude Code variable that opts in to gateway model discovery, in which the `/model` picker lists models from a gateway's `/v1/models` endpoint. Version 2.1.129 made this discovery opt-in, enabled by setting the variable to `1`. In versions 2.1.126–2.1.128 it had been automatic.

```
CLAUDE_CODE_ENABLE_GATEWAY_MODEL_DISCOVERY=1
```